**Q: I've always suspected that buying good AI tools isn't enough and that the people side decides whether staff adopt them. Does Anthropic agree?**

Yes, Anthropic's Enterprise AI Transformation Guide takes that view. It states that "Technical solutions alone cannot drive transformation" and that people and processes must evolve alongside the implementations. The guide also warns that organizations treating change management as an afterthought often struggle with adoption. In practice, Anthropic recommends starting change management by assembling a steering committee that represents critical business functions and decision-making authority, and then identifying and empowering change champions at every organizational level.